**Q: I'm reading up on how the Pitch Agent fills in a bank's PowerPoint template. After the slides have been populated and checked, is there anything left before the deck is handed over?**

One step remains. The pitch-deck skill, part of the Pitch Agent plugin in Anthropic's financial-services GitHub repository, organizes template population into five phases, and the last is Phase 5, Final Verification. In it, the skill tells Claude to run through the Final Quality Checklist before delivering the deck. The four phases that come earlier are extracting and validating source data, mapping content to template sections, populating slides with proper formatting, and a validate, fix and repeat loop. Final Verification closes the workflow after that loop.